**`skills/list`, `skills/get`, and `resources/read`**

An MCP server that serves skills to Claude answers three methods. `skills/list` returns one entry per skill in `skills`. `skills/get` returns the current entry for `params.uri` in `skill`, and a connector needs this call for each load. `resources/read` returns one `contents` item with the requested `uri` and either `text` or `blob`. All three results carry these members, where `ttlMs` is an integer (the value shown is an example) and `cacheScope` is `"public"` or `"private"`:

```json
{ "resultType": "complete", "ttlMs": 60000, "cacheScope": "public" }
```